**Q: We're a Perforce shop. Are Claude Code's isolated worktree sessions git-only? And will my `.env` come along?**

Git is only the default. Claude Code normally creates the isolated working copy with `git worktree`, but configuring a WorktreeCreate hook replaces that behavior, so you can use Perforce, SVN, Mercurial or another version control system. Your hook creates the directory and returns its path, which Claude Code uses as the session's working directory.

Your `.env` won't be copied for you. Since the hook replaces the default behavior, the CLI doesn't process `.worktreeinclude`. Any local configuration files the new worktree needs, `.env` included, have to be copied by your hook script.